**On-call health and Intake health compared**

The weekly handoff message defined by the `handoff` skill in Anthropic's On-Call Kit carries two measurement sections. In this kit Claude posts first-pass diagnoses of incidents and a human decides what to do. The two sections look at different parts of that arrangement.

| | On-call health | Intake health |
|---|---|---|
| What it reports | Incidents and pages versus last week, split by business-hours and off-hours; false pages; the rubber-stamp fraction; whether the trend is up or down | The week's median and worst time from symptom onset to incident declared |
| How it is derived | A comparison with the previous week | Onset from the alert/thread timeline, declaration from the incident record |
| Reason given | It is how the whole setup is measured over time (see `eval/replay.md`) | An intake path that isn't measured can't be fixed |
| Instruction attached | Required weekly; never omit it and never soften it | Routine delays of 40 minutes before a declaration are the process finding of the week |

One figure in On-call health needs a definition. The rubber-stamp fraction is the share of diagnoses that were acted on with no recorded verification step. The skill treats it as the early warning that humans have stopped cross-examining the diagnoses they are given, and it points to `eval/replay.md` for more on it.

Intake health concerns an earlier stretch of time, the gap between a symptom first appearing and someone declaring an incident. Both the median and the worst case are reported. The skill's 40-minute figure comes with a condition: it applies if incidents routinely run that long before anyone declares one, and in that case the delay becomes the week's process finding.